**Able to read a memory version but not to redact it**

Someone with only `roles/claude.viewer` on Claude Models on Google Cloud (Anthropic managed) can open a memory store's version history, yet a call to `POST /v1/memory_stores/{memory_store_id}/memory_versions/{memory_version_id}/redact` fails for them with HTTP 403. Redaction has no dedicated permission and is authorized by the one that also covers writing memories. Moving the person to the Claude User or Claude Admin role resolves the error, since both roles carry `memoryStores.update`.